**Test plan: acceptance cases for an on-demand compaction module**

The module under test wraps on-demand compaction on the Claude Messages API (beta, header `compact-2026-09-04`). It sends `"compaction": {"type": "summarize"}`, stores the signed `compaction` block that comes back, and builds later requests around it.

| Case | Setup | Expected result |
| --- | --- | --- |
| Request builder | Conversation settings include `context_management` for context editing | The compaction request omits that field, because it can't be sent with `compaction` |
| Token total | A compaction response with top-level `input_tokens` and `output_tokens` at zero | The total is taken from `usage.iterations` and includes the `compaction` entry |
| Cost ledger | One compaction, then ten requests carrying the block | One summarization call is recorded as billed; the ten requests add no compaction cost |
| Rate limiter | A compaction request is queued | It is throttled like any other request, since it counts toward rate limits |
| Lapsed instruction | A `role: "system"` message falls in the summarized range | The module treats its text instruction as no longer in force |
| Lapsed effort | That message also set a per-message effort level | Effective effort is the top-level `output_config.effort`, or the model default if unset, until a later message sets a level |
| Restoration | The instruction or level still matters | A new `role: "system"` message follows the next new `user` turn immediately |
| Persistence | Three more turns after restoration | The restated system message is still present in each request's history |

The token total case guards against a quiet failure: zeros are a valid response here, since Claude wrote no reply, and a tracker that reads them undercounts without raising an error.